**Does `""` count as present?**

Yes. When rebuilding an entry (a leaf) for the beta Access Transparency transparency log, an empty string served by the Compliance API's Activity Feed is a real string and is written as is. Code that discards empty values would wrongly remove the key. A served `null` works differently: like a missing value, it leaves the key out entirely rather than writing `null`. Something that is neither a string nor `null`, such as a boolean or an array, causes the whole event to be rejected. These are the rules for optional fields, such as `user_profile_id`.